To validate an MCP OAuth credential stored in a beta Managed Agents vault, an application posts to the credential's `/mcp_oauth_validate` subpath and receives a `BetaManagedAgentsCredentialValidation`. The credential's ID, rather than the vault's ID, goes in the first argument. The Anthropic TypeScript SDK spells the method in camel case as `mcpOAuthValidate` and places it under `client.beta.vaults.credentials`.

```
// POST /v1/vaults/{vault_id}/credentials/{credential_id}/mcp_oauth_validate
client.beta.vaults.credentials.mcpOAuthValidate(credentialID, { ...params })
```